Outside Amazon Bedrock, a request that declares `computer_20251124` gets a 400 error from Claude Fable 5.2 and from Claude Mythos 5.2. The same declaration, with its beta header, is accepted by Claude Opus 5, so agents migrated from that model are likely to contain it. The fix for these computer use agents has two parts: rework the agent loop for the newer toolset, and declare `computer_toolset_20260801` in place of the old tool.